A change review for a Sign in with Claude app (beta) has a precondition: the app's homepage must be on a proven domain, meaning one whose control you've shown with a DNS TXT record. Without that, you can't send the change for review from the Claude Console. The exception is a change that only removes the homepage or the logo.